**Q: New to the Claude app on Android. There are two little icons in the message box and I want Claude to talk back to me. Which one do I press?**

Press the one shaped like a sound wave. In the Claude mobile app, on both iOS and Android, the voice mode icon is that sound wave symbol, located beside the microphone icon in the text input field. Voice mode is the feature where you speak and hear Claude's answers.

The full sequence is short: open the Claude app, tap the sound wave icon, pick a voice for Claude, and begin speaking. The conversation starts as soon as you do.